**Q: I'd like to write my own little client for the Simple Chat App demo that shows off the Claude Agent SDK. Where do I connect, and what can I send?**

Connect to the WebSocket endpoint `ws://localhost:3001/ws` on the backend of Simple Chat App, which is the `simple-chatapp` directory in anthropics/claude-agent-sdk-demos. The client sends two types of message, with these shapes:

```
{ type: "subscribe", chatId: string }
{ type: "chat", chatId: string, content: string }
```

A `subscribe` message subscribes the client to a chat, and a `chat` message sends a message whose text goes in `content`. Both carry a `chatId` string that identifies the chat. Creating a chat is done separately, through the REST endpoint `POST /api/chats`.